**When to move a Claude Science chat out of a project**

Starting a chat outside the project solves two Claude Science problems. One is a failed lookup on a website or database, such as a lookup that depends on an API key you saved. The other is Claude not using the plugins because the project is shared, which Claude Science doesn't support yet; switching to a project private to you also handles that one. Both problems concern the new version of projects (beta) in Claude.